**Should Claude's own replies go back into the Bedrock message list?**

*Q: I'm already resending all of the user's earlier questions to Claude on Amazon Bedrock. Surely I can skip Claude's own answers, since it wrote them?*

Include them. Claude and Amazon Bedrock don't store the responses you receive, so Claude has no memory of what it said earlier. The message list should hold all previous exchanges, meaning both user messages and assistant responses (the assistant role is Claude's side of the conversation). For a simple arithmetic chat, the request would contain:

1. user: "What's 1 + 1?"
2. assistant: "1 + 1 is 2."
3. user: "And 3 more?"

With that complete history, Claude can tell that "And 3 more?" means adding 3 to the previous result of 2. Dropping the assistant message would also leave two user messages in a row, and the API requires the roles to alternate.